**Q: What's the difference between "keep-tail" and "background" compaction for Claude? And does compacting invalidate the thinking in turns I keep?**

Both are variants of on-demand compaction in the Messages API, where Claude writes a summary of earlier messages at your application's request. They answer different questions.

Keep-tail compaction is about what survives: older turns are summarized, and the last few turns follow the summary word for word. Background compaction is about timing: the compaction request runs while the conversation continues on its full history, and the summary is swapped in when it arrives.

Thinking blocks in the kept turns are not necessarily lost. On models with preserved thinking, they can stay valid, but only under stated conditions, so check those conditions before relying on it.